Fallback means passing an unchanged request to a second Claude model after the first returned a refusal (a decline by a safety classifier). It usually works, since every model has its own safeguards. Repeating the call on the original model usually doesn't, as that model tends to decline the same request again. One cost comes with the approach on the Claude API: the second model writes the answer, and it might be less capable than the first.